**First run of a latency search on a Claude workload: baseline against my best candidate?**

Leave the candidate out. A measured latency search, which compares many speed changes to a Claude workload on an eval, opens with a baseline run containing only your current setup. Run that setup twice, side by side, over the same tasks. Since both copies are the same setup, the gap between them is the noise, and you read it in two units: seconds and quality. Those noise figures are what let you write the search's decision rules with actual numbers filled in before any candidate is compared.